"Why would we pull our meeting recordings out and transcribe them again?" asks Lena, an engineering manager reviewing a proposal from her knowledge-base team. She wants a reason before she funds it.

The `scribe` skill in the partner-built Zoom plugin for Claude gives three typical reasons to export Zoom-managed recordings and re-transcribe them with Zoom Scribe. A team may need its own retention or search pipeline. It may need transcript settings that differ from the Zoom-managed defaults. Or it may want to enrich recordings with its own summarization or tagging flow.

Lena's team wants to tag design meetings by project, which falls under the third reason. The skill chain for the work uses `zoom-rest-api` to fetch or download the recordings and `scribe` to transcribe the exported media.